**`settings` on Claude Tag's Set Up Slack Channel endpoint**

`settings` is an optional part of a Set Up Slack Channel request (`POST /v1/organizations/claude_tag/slack_channels`) in the Claude beta API. When sent, it is applied the way an update to the channel applies it. Setting the channel up for Claude Tag and applying `settings` happen as two steps. Should the second step be refused, the response is that refusal, the channel stays set up with every setting unset, and the error's `details.slack_channel_id` holds the channel's identifier.